# Worked example: "Anthropic could not assume the verify role"

An engineer is setting up customer-owned storage on Amazon S3 for Enterprise Frontier Safeguards (EFS, in beta). She has registered a new bucket as External Storage through the Admin API and now sends the activate request.

**The response.** She gets a 400 whose `error.details.error_code` is `storage_verification_failed`, the code for a failed check. Under `error.details.failed_checks` she finds the problems, each an object holding `check`, `role`, and `message`. The general rule is to fix everything listed and activate again. Her first `message` begins with "Anthropic could not assume the verify role", which has a set order of investigation.

**First, role names.** A new bucket fails this check if its IAM roles have fixed names such as `anthropic-efs-ingest`. The remedy would be to delete the External Storage, register a new bucket name, and use Anthropic's setup file. Her roles aren't named that way.

**Second, the origin of the setup.** She confirms that the setup was created from Anthropic's setup file.

**Third, organization policy.** The remaining question is whether an AWS organization policy is blocking Anthropic. AWS CloudTrail records the call whenever Anthropic assumes one of her roles, so she opens **Event history** and switches to `us-east-2`, since the view covers one region at a time. Records there last 90 days without any configuration.

**Sorting refusals.** A refusal alone proves nothing. **Test setup** and Anthropic's daily check deliberately omit or falsify the external ID or the source identity (the value naming the kind of work), and roles must reject those requests. She looks instead for a refused request that had her external ID and a source identity the role accepts. That combination might point to an organization policy, so finding it would send her to review those policies before she calls activate again.